Kofi, a computer science student, has his Model Context Protocol (MCP) server producing neatly typed weather data. He also wants a readable text version for the language model, and he has been gluing strings together in the middle of each tool.

The official weather server example for the TypeScript MCP SDK moves that job into formatting helpers. Besides its output schemas, which describe the structured data, it defines `formatAlert` and `formatPeriod`. Each turns one record into labeled lines for the model to read, joined with `"\n"`:

```typescript
function formatAlert(alert: Alert): string {
  return [
    `Event: ${alert.event}`,
    `Area: ${alert.area}`,
    `Severity: ${alert.severity}`,
    `Description: ${alert.description}`,
    `Instructions: ${alert.instructions}`,
  ].join("\n");
}

function formatPeriod(period: Forecast["periods"][number]): string {
  return [
    `${period.name}:`,
    `Temperature: ${period.temperature}°${period.temperature_unit}`,
    `Wind: ${period.wind_speed} ${period.wind_direction}`,
    `Forecast: ${period.detailed_forecast}`,
  ].join("\n");
}
```

`Alert` and `Forecast` are types derived from the output schemas with `z.infer`. The text goes into the tool result's `content`.